# Checklist: adapting the threat-modeling step to your own code

The Claude Cookbook vulnerability detection agent (April 22, 2026, Python Claude Agent SDK, `claude-opus-4-7`) ships with a demonstration target, `canary.c`. To try other code, point `TARGET_DIR` at your checkout. A real target requires authorization to assess it.

**Know the output format.** The threat model is a Markdown document titled `# Threat Model: <system name>` with a fixed five-section schema:

| # | Heading | Table columns |
| --- | --- | --- |
| 1 | System context | none |
| 2 | Assets | `asset`, `description`, `sensitivity` |
| 3 | Entry points & trust boundaries | `entry_point`, `description`, `trust_boundary`, `reachable_assets` |
| 4 | Threats | `id`, `threat`, `surface`, `asset`, `impact`, `likelihood` |
| 5 | Open questions | none |

**Replace the owner answers.** The sample answers describe only the canary. For deployment, it is a local CLI that takes a file path from argv and is not network-facing. For attacker control, the input file is wholly attacker-controlled, like an email attachment or a download. For blast radius, the process runs unsandboxed as the invoking user, so memory corruption means code execution as that user. Your application owner supplies the equivalents.

**Update the engagement context.** This text block states the scope of the assessment, and its claims must be true for your target. The recipe attaches it to the Claude Code preset system prompt with the `append` key in `ClaudeAgentOptions`:

```python
system_prompt={"type": "preset", "preset": "claude_code", "append": ENGAGEMENT_CONTEXT},
```

**Check the tools against the scope.** The canary's engagement context calls the target read-only source with no execution. The agent reads code and writes `THREAT_MODEL.md` with file tools, while the shell tool is blocked:

```python
allowed_tools=["Read", "Write", "Edit"],
disallowed_tools=["Bash"],
permission_mode="acceptEdits",
```